Force-pushes are the reason contributors to the Claude SDKs and the CLI rebase certain work with the `--onto` form of the command:

```sh
git rebase --onto <new-base> <old-base-sha>
```

The branches that get force-pushed are the ones kept for unreleased API features, one per feature. Hand-written code for such a feature is aimed at that feature's branch. The rule is set out in the CLAUDE.md file of the anthropic-sdk-typescript repository.